Data exports for Claude Team and Enterprise organizations don't include the new version of projects yet. That version, in public beta on both plans, is the one where a user describes the work in one conversation and Claude runs parallel threads for the pieces. Owners should know about this export gap before turning the feature on for their organization.